**Identifying a Claude button variant by its hex values**

A background of `#FFFFFF` that turns `#F5F4ED` on hover, with `#141413` text and a `#87867F` border, is the light Claude button. A background of `#141413` that turns `#262624` on hover, with `#FAF9F5` text and a `#73726C` border, is the dark Claude button. The value `#141413` appears in both, as text in the first and background in the second. These two palettes cover the sign-in and Linked billing buttons of Claude Platform OAuth (beta).